**`BetaErrorObject`**

`BetaErrorObject` is a union type in the Claude API's Beta reference, which means that a value of this type is one of several alternative error object types. The definition is:

```
BetaErrorObject = BetaInvalidRequestErrorObject or BetaAuthenticationErrorObject or BetaBillingErrorObject or 6 more
```

Its variants include `BetaInvalidRequestErrorObject`, `BetaAuthenticationErrorObject` and `BetaBillingErrorObject`. Six further variants belong to the union in addition to those three.